An empty spot in Anthropic's Verification Portal, where you expected zero data retention (ZDR) terms, is a cue to ask someone. Your account team, or the Anthropic sales team if you lack one, can be asked about permission to offer ZDR, the applicable terms, and the way to accept them. The ability is limited to some companies. It's meant for eligible customers whose requests you run on Claude models that require data retention, a setup known as offering ZDR to end customers.